After handing all browsing to a low-cost helper, a podcast-research startup removed web access from its main agent. Now the main agent stitches the helper's notes into episode briefs with no way to open a cited page.

The research pattern for Claude Managed Agents multiagent sessions (beta) keeps verification and the final synthesis with the lead agent. The lead's own `agent_toolset_20260401` enables `web_fetch` and `web_search` in `configs`, so it can verify sources itself. It spawns a copy of itself only for a sub-analysis that needs its full capability. In the Python SDK, with `worker` as the "Web researcher" agent on `claude-haiku-5-5`:

```python
lead = client.beta.agents.create(
    name="Research lead",
    model="claude-opus-5-6",
    system="Delegate reading-heavy questions to Web researcher, and start a workflow run when a few spawns cannot cover them. Keep verification and the final synthesis for yourself; spawn a copy of yourself only for a sub-analysis that needs your full capability.",
    tools=[{"type": "agent_toolset_20260401",
            "default_config": {"permission_policy": {"type": "auto"}},
            "configs": [{"name": n, "enabled": True} for n in ("web_fetch", "web_search")]}],
    multiagent={"type": "multiagent_20261001",
                "subagents": {"type": "enabled", "predefined_agents": [worker.id, {"type": "self"}],
                              "inline_agents": {"type": "disabled"}},
                "workflows": {"type": "enabled", "predefined_agents": [worker.id],
                              "inline_agents": {"type": "disabled"}}},
)
```

A copy runs on the same model as the lead, while the worker's tokens are billed at its own model's rates.